Each season, a fashion retailer opens a fresh Slack channel for the new collection. To save typing, a developer plans to reuse last season's Terraform block by swapping in the new channel's ID:

```hcl
slack = {
  workspace_id = "T01ABCD2EFG"
  channel_id   = "C0123456789"
}
```

In Anthropic's Terraform provider for Claude Tag (Claude in Slack, a beta API limited to Claude Enterprise organizations), that edit is destructive. Pointing `slack` in an existing `anthropic_beta_claude_tag_slack_channel` resource at another channel is a channel replacement. With deletion protection off, Terraform removes the first channel from Claude Tag and deletes its sessions and memory. The replacement cannot be undone.

The retailer should leave `slack` unchanged in the old block. The new season's channel gets its own resource, added after looking the channel up with the Claude Tag API to see whether it is already set up.